**Typefully integration for Claude: comment and thread tools**

The Typefully integration for Claude includes six tools whose names refer to comments or threads:

```
create_comment
list_comments
delete_comment
comments_add_comment_to_thread
comments_resolve_thread
delete_thread
```

They are part of the 24 tools shown on the Claude marketplace listing for Typefully, a social media scheduler. The same listing says that a user can ask Claude to add, reply to, and resolve comments on drafts.